Reading an existing note, creating a new task and editing either one are actions that a NotePlan user on macOS can reach through a plugin in the Claude marketplace. Organizing folders, spaces and tags is covered too. These abilities are claimed in the listing for Noteplan, the MCP server for interacting with the NotePlan app, which names notes and tasks as the things that it reads, creates and edits.